Hana maintains a build pipeline with a step that undoes an agent's file edits. She wants to know how to tell from the logs that the undo worked, and she worries that reopening the old session might set the agent working again.

The step rewinds a Claude Agent SDK file checkpoint (a restore point identified by the UUID of a prompt that started a turn) through the Claude Code CLI:

```bash
CLAUDE_CODE_ENABLE_SDK_FILE_CHECKPOINTING=true claude -p --resume <session-id> --rewind-files <checkpoint-uuid>
```

On success the command prints a confirmation containing the UUID she passed:

```
Files rewound to state at message <checkpoint-uuid>
```

It then exits without sending a prompt, even though it resumes the session. Hana can look for that line in the step's output. The rewind restores files on disk only, and the conversation history stays intact.